While tracing requests by hand, Kenji gets stuck on a puzzle: the server compares each check-in with the previous one, but a job nobody has claimed has no previous check-in. The Claude API's Record Heartbeat endpoint resolves this with a literal. For the first heartbeat, which claims an unclaimed lease on a work item, the query parameter `expected_last_heartbeat` is set to `NO_HEARTBEAT`:

```bash
curl "https://api.anthropic.com/v1/environments/$ENVIRONMENT_ID/work/$WORK_ID/heartbeat?expected_last_heartbeat=NO_HEARTBEAT" \
    -X POST \
    -H 'Content-Length: 0' \
    -H 'anthropic-version: 2026-10-21' \
    -H 'anthropic-beta: managed-agents-2026-04-01' \
    -H "Authorization: Bearer $ANTHROPIC_API_KEY"
```

On each later heartbeat, the parameter must echo the server's previous `last_heartbeat` value exactly. A mismatch returns 412 Precondition Failed, except that no comparison happens for `stopping` or `stopped` work items. Outside such tracing, the pre-built environment worker in the SDKs and CLI calls this endpoint automatically.